**Keeping the main thread clean versus watching each step**

Two different goals point to two different Claude Code tools. If a dependency audit, log analysis or deep search would fill the conversation with intermediate output nobody will look at again, the work should be isolated, and that calls for a subagent. If the user wants to observe the procedure and steer it step by step in the main thread, it should be a skill. Anthropic offered this distinction in its June 18, 2026 article "Steering Claude Code," naming isolation as one of the main reasons to pick a subagent.